**Q: Can the compliance activity feed show that an export held just one member's own data?**

Yes, through the optional `scope` field, which describes the breadth of the export. On `org_data_export_started` and `org_data_export_accessed` activities returned by the Compliance API endpoint GET `/v1/compliance/activities`, `scope` is `member_own_data` when the export holds only the data of the member who requested it. Be careful with entries that lack the field, because there are two possible causes: `scope` is absent on every other export, and it is also absent on records written before the field was introduced. For an old record, a missing `scope` therefore does not tell you how broad the export was.